**After the Claude API compacts a chat, does it remember the summary by itself, or do I need to send something?**

You need to send it. With threshold compaction (beta), which summarizes older context at a token trigger, later requests must include the returned `compaction` block to continue from the shortened prompt. The easiest approach is to append the whole `response.content` as the assistant turn, add the next user message, and call again with the same beta and edit. In Python:

```python
import anthropic

client = anthropic.Anthropic()
messages = [{"role": "user", "content": "Help me build a website"}]
response = client.beta.messages.create(
    betas=["compact-2026-01-12"],
    model="claude-opus-5-6",
    max_tokens=16000,
    messages=messages,
    context_management={"edits": [{"type": "compact_20260112"}]},
)
messages.append({"role": "assistant", "content": response.content})
messages.append({"role": "user", "content": "Now add error handling"})

response = client.beta.messages.create(
    betas=["compact-2026-01-12"],
    model="claude-opus-5-6",
    max_tokens=16000,
    messages=messages,
    context_management={"edits": [{"type": "compact_20260112"}]},
)
```

Appending only the text would leave the block out.